**How many REST resources do I need to learn for Claude Managed Agents? I can't find the URL for containers.**

There are four core concepts in Claude Managed Agents, but only three of them have an endpoint. The Agent, a persisted and versioned definition of capabilities and persona, lives at `/v1/agents`. The Session, a stateful interaction with one such agent, lives at `/v1/sessions`. The Environment, a template for provisioning containers, lives at `/v1/environments`. You can't find a URL for the fourth concept because the Container has no endpoint of its own. It is the isolated compute instance where the agent's tools execute, and its configuration comes from the environment. For ordering, start with the agent, since it has to exist before any session can begin.